**Retrospective: three surprises after linking a Claude Max plan**

A two-person project linked one member's Claude Max plan to a Claude Console organization to receive the plan's monthly Claude API credits. This review records what went differently than expected and why.

*The credits went to the wrong organization.* The subscriber picked an old test organization. Looking for a way to switch, he found none: a plan links to one Console organization, each organization accepts credits from one plan, and the user can't change the link. Contacting support is the only route to a different organization, so the link should have gone to the organization used for building.

*An experiment drained the balance.* A side project and the main application both called covered products in the linked organization, and all such usage draws from one shared balance. The fix is to move the side project into its own workspace and set that workspace's spend limit.

*Saving credits for later didn't work.* The pair held back usage one cycle, hoping to spend more in the next. Unused credits expire at the end of each billing cycle (monthly on annual plans) and don't roll over. The next batch arrives shortly after the plan payment is processed.

*A note for next time.* The pair now plans to buy credits as well. Included credits will be spent first and purchased credits afterward. Auto-reload looks at the purchased balance alone, so it will reload when that balance hits the threshold even while included credits are still available.